**Denied spend limit increase requests in the Claude Compliance API**

*Q: I reused my parser for approved increase requests on the denied ones, and `amount` is never there. Shouldn't the two events share a schema?*

They differ. In the Claude Compliance API activity feed (`GET /v1/compliance/activities`), a denied usage credit spend limit increase request appears as `extra_usage_spend_limit_increase_request_denied`. That activity has no `amount` field and no `spend_limit_id` field, although `extra_usage_spend_limit_increase_request_approved` has both.

The denied event gives you `requester_user_id` and `spend_limit_increase_request_id`, the latter being the tagged ID of the request that was denied. Both are optional and nullable. Branch on the activity's `type` and read only those two request fields for denials, alongside common ones such as `actor` and `created_at`.